**Q: `bücher.example` was accepted in my Messages API domain filter. Can I reuse that exact string for my Claude managed agent?**

No, because `ü` is not an ASCII character. Any domain in an `allowed_domains` or `blocked_domains` list on a Managed Agents toolset has to be ASCII, and that covers both the `web_search` and `web_fetch` entries.

Your earlier result is consistent with this. The Messages API accepts Unicode entries, although it recommends against them, so the ASCII requirement is a point where the two APIs part ways. While you review the list for Managed Agents (Beta, with the `managed-agents-2026-04-01` header), also confirm that it has no more than 64 domains and that no `web_fetch` entry contains a path.